Full coverage, an unrestricted number of findings and an unadorned reply are the three things that the batch content moderation prompt for Claude asks for at its end. Claude is reminded to analyze every message in the batch for a violation. It is told to select any number of violations that reasonably apply. It is also told to leave markdown formatting and code fences out of the response, which the Python example goes on to parse as JSON. In the prompt, these closing lines are grouped as "Important Notes".